**`repo`, `url` and `path` in an `allowedPluginMarketplaces` entry**

In Claude Desktop on 3P, each entry in `allowedPluginMarketplaces` points to a plugin marketplace, a `marketplace.json` catalog that lists Claude plugins. Editing an entry's `repo`, `url` or `path` isn't handled as a simple address update. Claude Desktop treats the edited entry as a new marketplace and uninstalls the plugins of the old one. An administrator who relocates the same marketplace can keep users' plugins by following the move procedure, which sets `expectedName` on the new entry and needs Claude Desktop 3.6556.1 or later on every device.